**The "plan mode on" indicator in Claude Code**

The words "plan mode on" in the Claude Code status bar tell you that Claude will analyze your codebase and produce a plan while leaving source files unedited. You get that indicator by pressing Shift + Tab repeatedly until it appears. The feature it signals is Plan Mode, one of the entries in the Shift + Tab menu.